Fast mode, a paid option for lowering Claude API latency, works on one term of a task's wall-clock time. That time is approximately calls × time to first token + output tokens ÷ output speed + everything else, and the term in question is output tokens ÷ output speed. Producing fewer output tokens, thinking included, shrinks that same term while adding no cost in dollars. No added cost does not mean no risk, though: shorter output still needs an eval to show quality held and a measurement to show the wait fell.